An IT-training firm plans a quiz app for iPhone that calls Claude from the device without a key. The firm holds special access through the Cyber Verification Program, and its roadmap assumes that the app will inherit it.

That assumption has to go. An app that authenticates with App Attest, Apple's service for proving that an installation is genuine, can't use relaxed safeguards or models that need special access, such as Claude Mythos models. The reason is distribution: anyone can install the app. The limit therefore applies even when the organization has that access through the Cyber Verification Program or a similar program.

What the quiz app can call is any Claude model that's available to all customers, so the firm picks one of those. App Attest runs through the Claude for Foundation Models Swift package, which is in beta and requires the OS 27 betas.